A 400 error on a Claude Messages API request meant to continue a `pause_turn` response, which signals that a server-tool loop hit its iteration limit, can come from a missing resumption token. This applies to continuation requests that have one particular beta feature enabled, under which paused turns are picked up by token. That feature is Resumable Messages.